Tool output in a biotech company's session archive never runs past roughly ten thousand bytes. Hoping to remove the ceiling, a developer set it to zero and received an error.

Two query parameters on the Compliance API's remote session messages endpoint, available to Claude Enterprise organizations, control how much of each tool block comes back. `tool_use_input_max_bytes` caps tool call inputs, and `tool_result_max_bytes` caps tool results. Each defaults to 10,000 bytes. A value of `0` is rejected with 400 Bad Request. The value that asks for the most is `-1`, which selects the server maximum of about 1 MiB for each string:

```bash
curl --fail-with-body -sS -G \
  "https://api.anthropic.com/v1/compliance/apps/sessions/remote/cse_01WpQrStUvXyZaBcDeFgHjK6/messages" \
  -H "x-api-key: $ANTHROPIC_COMPLIANCE_ACCESS_KEY" \
  -H "anthropic-version: 2026-10-21" \
  --data-urlencode "tool_use_input_max_bytes=-1" \
  --data-urlencode "tool_result_max_bytes=-1"
```

That maximum is still a cap, and a block that gets cut off carries `"truncated": true`.